**Greptile plugin tools: what do they cover?**

The tools in the Greptile plugin for Claude Code fall into three areas. Greptile itself is an AI code review agent that works with GitHub and GitLab.

- **Managing pull requests:** you can list them and filter by repository, branch, author or status.
- **Accessing detailed code reviews:** you can open the review Greptile produced for a given pull request.
- **Searching feedback:** you can search across all Greptile-generated feedback.

As an example, a developer could narrow pull requests to one repository and one author, open the detailed review for one of them, and then search Greptile's feedback for comments about error handling.